`@Generable`, `Tool`, `Transcript` and `LanguageModelSession` appear throughout code written with Claude for Foundation Models, the beta Swift package, yet all four come from Apple's Foundation Models framework:

```swift
let session = LanguageModelSession(model: model, tools: [FindRestaurantsTool()])
```

Apple's documentation at https://developer.apple.com/documentation/foundationmodels covers these types and the rest of the framework surface. The Messages API underneath the package is described separately, in the Claude API reference.